Including people with personal email addresses in a Claude organization

Lucia coordinates a community food bank. She has an address on the charity's own domain, but most of her volunteers use Gmail, Yahoo or Hotmail. She had to sign up for Claude with a business address, so she concluded that the volunteers were shut out.

That requirement covers only the person who creates the account. On Claude Team and Enterprise plans, the account creator must use a business email address, while public domains like @gmail.com, @yahoo.com and @hotmail.com can be added as allowed domains for other members of the organization.

Adding domains is open to Owners of organizations that are not using domain capture. Lucia qualifies, so she clicks "Add or edit domains" under Domains, enters a public domain in the "Update organization email domains" modal, clicks "+" and then clicks "Save."